**The drug-response slide example in AI Fluency for Scientists**

AI Fluency for Scientists (beta), a Claude Academy course, uses this sample job: "Turn this week's measurements of how the cells responded to the drug into one slide for lab meeting." It splits the job into four steps:

1. Clean the data: subtract background readings and remove samples that failed.
2. Run the statistics: compare each dose of the drug with the untreated cells.
3. Make the figure: plot the data and mark the significant differences.
4. Draft the slide: put together a title, the figure and three lines of text.